Setting `timeout` disables a safeguard in the Anthropic TypeScript SDK. Normally the SDK refuses a non-streaming Messages request whose `max_tokens` is above 21,333 by throwing an `AnthropicError`. With a `timeout` present, that check doesn't run. The size of the value is irrelevant, and so is the place where you set it, client or request.

```typescript
const client = new Anthropic({
  timeout: 60 * 1000 // milliseconds; also turns off the long-request check
});
```

Take this route only if you can't stream the response and can't bring `max_tokens` down to 21,333 or less.